`cloud_recording:delete:recording_file` is the granular OAuth scope for deleting one recording file of a Zoom meeting or webinar, according to the granular scopes reference in the partner-built Zoom plugin of Anthropic's knowledge-work-plugins repository. A different scope, `cloud_recording:delete:meeting_recording`, applies to the endpoint that deletes a meeting's or webinar's recordings. Each of the two also appears with `:admin` and `:master` suffixes, for example `cloud_recording:delete:recording_file:master`.